**Timeline: the release of file creation in Claude**

**September 9, 2025: announcement.** Anthropic published "Claude can now create and edit files." The post said that Claude could produce and edit four kinds of file (Excel spreadsheets, documents, PowerPoint slide decks and PDFs) directly in Claude.ai and the desktop app. Anthropic contrasted this with receiving only text responses or in-app artifacts: a user could now describe a need, upload relevant data and get ready-to-use files in return.

**September 9, 2025: preview access.** On launch day, file creation was offered as a preview to users on the Max, Team and Enterprise plans. Pro users were not included yet, and Anthropic said they would get access in the coming weeks.

**October 21, 2025: general availability.** An update added to the post said that file creation was generally available for paid plans, with network and egress controls.

**October 30, 2026: the date that governs the word "Max."** An editor's note on the post says that mentions of Max from before this date include what are now the Max and Ultra plans. The September 2025 preview for "Max" users should be read in that wider sense.

The post also carries a warning about data. Anthropic says that the feature gives Claude internet access to create and analyze files, and that this may put a user's data at risk. Its instruction to users is direct: "Monitor chats closely when using this feature."